`cma-onprem` and `cma-onprem-egress` are the two server Services that the egress gateway must be given when self-hosted Claude Managed Agents was first installed at 0.15.0 or earlier and keeps its old Kubernetes names through `earlierNames: true` in the server values file. Put them in each sandbox values file that has `egress.mode: gateway`:

```yaml
egress:
  gateway:
    serverService: cma-onprem
    serverEgressService: cma-onprem-egress
```

If one of those files omits the Service names, `helm upgrade` fails.